# Exam question with model answer: tools in a PHP stream

**Question.** A warehouse console uses the Anthropic PHP SDK (v0.5.0 or later) to ask `claude-opus-5-6` about stock through the Claude API. The operator wants to watch the input of a tool call appear on screen, and the program must then execute the tool. (a) How do the tool definitions reach a streaming request? (b) Where does the live display get its data? (c) A colleague proposes appending those fragments to a string and decoding it for execution. What does the SDK offer instead?

**Model answer.**

(a) `createStream` takes them in the named argument `tools`.

(b) Fragments come on deltas of type `InputJSONDelta`, in the property `partialJSON`. Full marks require `JSON` in uppercase.

(c) `MessageAccumulator` assembles the complete message, with tool input already parsed and with the stop reason and usage attached, so manual joining has no purpose. One loop can feed both the screen and the accumulator:

```php
$stream = $client->messages->createStream(
    model: 'claude-opus-5-6',
    maxTokens: 64000,
    tools: $tools,
    messages: [['role' => 'user', 'content' => 'Check the stock level of item A-100']],
);

$accumulator = MessageAccumulator::forMessages();
foreach ($stream as $event) {
    $accumulator->accumulate($event);
    if ($event instanceof RawContentBlockDeltaEvent && $event->delta instanceof InputJSONDelta) {
        echo $event->delta->partialJSON;
    }
}
if (!$accumulator->isComplete()) {
    throw new RuntimeException('The stream ended early');
}
$message = $accumulator->message();
```

The listing omits the `use` lines, among them `use Anthropic\Lib\Streaming\MessageAccumulator;`.

**Marking note.** An answer to (c) is incomplete unless it states that parsed input comes back empty when the JSON was invalid, and that the program must therefore validate it before running the tool.